BYOS, short for Bring Your Own Storage, is a Zoom Video SDK feature that saves cloud recordings directly to the customer's own Amazon S3 bucket, so no downloading is required. While a Video SDK session records, Zoom uploads files such as .mp4, .m4a and .txt into the bucket, authenticating with either an IAM role or an access key. A use-case guide in the Zoom plugin for Claude describes the feature; the plugin sits in the partner-built folder of the anthropics/knowledge-work-plugins repository on GitHub.